A developer ships a small Go command-line tool to field technicians. It calls Claude through the `vertex` package of the Anthropic Go SDK, and she has noticed how much the dependency adds to the size of the compiled program.

Two releases from December 2026 addressed this. Version 2.23.0, released on 2026-12-16, cut the SDK's binary size overhead by 59% in basic programs. That figure describes the SDK's overhead in basic programs, and it is not a reduction of the whole binary. Version 2.25.0, released on 2026-12-18, then added `vertex.NewClient` for smaller binaries.

Upgrading to 2.25.0 or later gives her both changes. After the upgrade, she creates her Vertex client with `vertex.NewClient`.